**Picking the key that signed a Claude sign-in ID token**

To find the right key for an ID token from the sign-in with Claude beta, start with the token's header, which names the signing key through its `kid` and `alg`. Look for the key with those same values in the published key set, where ES256 keys are P-256 elliptic curve keys and RS256 keys are RSA keys. That set is fetched from the `jwks_uri` in the discovery document rather than hardcoded.